**Why a shorter Claude API prompt can fail to save money**

A developer who trims the fixed opening portion of a Claude API request, the prompt prefix, may find that cost per completed task has not dropped. Material removed from the prefix can still be needed, and the model may use additional turns to fetch it. Sending just what a task requires and leaving the rest for the model to retrieve is called progressive disclosure. It targets input tokens, but whether a particular change pays off depends on the workload, so run the project's eval on each change before keeping it.